**Calling Claude through Bedrock's `bedrock-runtime` endpoint. Is the plain `anthropic.claude-...` string what I pass, or something longer?**

Something longer. Amazon Bedrock's `bedrock-runtime` endpoint takes an inference profile ID, which you build by placing a prefix such as `global.` or `us.` before the base model ID. With the base ID `anthropic.claude-opus-5-5` and the `global.` prefix, the value to pass is:

```text
global.anthropic.claude-opus-5-5
```

Prefixes are listed per model, so check the API model IDs list for Claude on Amazon Bedrock (`bedrock-runtime`) to see which ones your model has. Dated Claude models from before the 4.6 generation also need a prefix on this endpoint.